**Zoom Rooms dashboard scopes**

`dashboard:read:issues_zoomroom` is a granular OAuth scope shared by two Zoom dashboard endpoints: Get issues of Zoom Rooms and Get top 25 issues of Zoom Rooms. `dashboard:read:list_zoomrooms` is shared in the same way, by List Zoom Rooms and Get top 25 Zoom Rooms with issues. A third scope, `dashboard:read:zoomroom`, belongs to Get Zoom Rooms details. The granular scopes reference in the partner-built Zoom plugin, in Anthropic's knowledge-work-plugins repository, lists all three with `:admin` and `:master` variants.